The listing-plus-custom-connector pattern is a supported way to distribute an MCP server to Claude users. The developer lists the connector in the Anthropic Directory with safe, broadly applicable defaults. Enterprise customers receive a separate URL, offering elevated permissions or tenant-specific configuration, which they add to Claude as a custom connector (a server added by entering its URL). Claude handles that second URL as a custom connector rather than as the directory listing, so it can mark the connector's open MCP Apps **Unverified**.